**`ANTHROPIC_GOOGLE_CLOUD_BASE_URL` in Claude Code**

`ANTHROPIC_GOOGLE_CLOUD_BASE_URL` overrides the endpoint URL that Claude Code uses for Claude Models on Google Cloud (Anthropic managed). One use is routing requests through an LLM gateway. The variable also affects another requirement: on Claude Code v2.1.307 or later, setting it means that `ANTHROPIC_GOOGLE_CLOUD_WORKSPACE_ID` is no longer required. The address in the example is a placeholder for the gateway's real URL.

```bash
export ANTHROPIC_GOOGLE_CLOUD_BASE_URL="https://gateway.example.com"
```